Claude Fable 5.2 at `high` effort produced these mean costs per session, in USD, on Anthropic's 20-issue triage job:

- 5-minute prompt cache: $2.18 with no pauses, $4.16 with 10% of turns paused, $20.36 with every turn paused 6 minutes.
- 1-hour prompt cache: $2.66, $2.82 and $2.61 on the same schedules.
- 5-minute cache with keep-alive requests: $2.23, $2.29 and $2.50.

A keep-alive request is a `max_tokens: 0` call on the unchanged prefix that keeps the cache warm. Costs are at list prices.